**When I count tokens for a Claude conversation and some thinking blocks get dropped, are they still included in the number? I figured everything in my payload gets counted.**

They aren't included. Token counting on the Claude API leaves dropped thinking blocks out of the count that it returns.

One way a block gets dropped is through the prefix check on models with preserved thinking, such as `claude-opus-5-6`. Suppose you add a `system` prompt partway through a conversation, then count tokens with `thinking.block_binding.prefix_mismatch_behavior` set to `"drop_block"` and the beta header `anthropic-beta: thinking-binding-controls-2026-08-01`. The thinking blocks that sit after that change fail the check and are discarded, so their tokens are missing from the total even though you sent them.